Model entitlements, a beta feature for Claude Enterprise plans announced on July 1, 2026, give admins control over two things: which models their users have access to, and which effort levels those users can use. Effort levels are settings such as Medium and High. An admin can apply these controls to specific roles or to the whole organization.